A parcel locker startup wants a tally of API keys per workspace in its Anthropic organization. The first version has a large bucket labeled "unknown", filled with keys whose `workspace_id` is `null`.

On Admin API version `2023-06-01`, that `null` has two meanings: the key is in the Default Workspace, or it covers all workspaces. Version `2026-10-21` separates them. Its list, retrieve and update responses for API keys drop `workspace_id`, without an error, and return `scope`. A workspace key has its real workspace ID in `scope.workspace_id`, the Default Workspace included. An all-workspaces key has `scope: {"type": "organization"}` and no `workspace_id`. In Python, on parsed JSON:

```python
scope = key["scope"]
if scope.get("type") == "organization":
    bucket = "all workspaces"
else:
    bucket = scope["workspace_id"]
```

The `workspace_id` filter on the API key list is unchanged.